A new feature can be given a privacy impact assessment (PIA) written in the team's own house format, checked for consistency with policy through a policy diff, and accompanied by a list of conditions. The process opens with intake questions about the feature. In the `privacy-legal` plugin of Anthropic's Claude for Legal repository, the command that carries it out is `/privacy-legal:pia-generation [feature]`, with the feature named as the argument.